**Can I get a rundown of our escalations from Claude Tag instead of scrolling the channel?**

Yes, and you can ask at any time. When Claude Tag is triaging your support escalations channel, it can summarize what was posted over whatever period you choose, and it can tell you which escalations still need a person. For instance, you could ask it for everything posted since yesterday morning along with the items that are still waiting on someone. In your request, you can name the kind of escalation that your team takes first.